**Screen sharing, remote control and whiteboard in the Zoom Meeting SDK for Web**

The Zoom Meeting SDK for Web lets users of Chrome, Firefox, Safari and Edge send a screen share, give remote control and edit a whiteboard. None of those three actions is supported on iOS/iPadOS or Android. Receiving a screen share and viewing a whiteboard are supported on all six platforms. Safari's screen share sending has a condition: Component View is supported, while Client View requires Safari 17+ with macOS 14 Sonoma+. The Zoom plugin for Claude, a partner-built plugin, gives these entries in its browser support reference.